Numbers written in e-notation, such as `6.626e-34` for Planck's constant and `3e8` for the speed of light, worked on the first try in the photon energy task of the Claude Cookbook's "Tool evaluation" sample report (September 2025).

```python
6.626e-34 * 3e8 / (550e-9)
```

That single call produced 3.614181818181818e-19. Although the recipe's example `calculator` tool rejected `^`, `sqrt` and `round()` in other tasks, scientific notation is a format it processes correctly.